The setup wizard of a small reporting tool, built for farm cooperatives, asks each customer to paste the key that will read their organization's Claude events. Its validator accepts a single prefix, and the developer wonders whether it turns away good keys.

It does, because two key types can call the Compliance API Activity Feed, the organization's record of events. One is a Compliance Access Key, which starts with `sk-ant-api01-`; the other is an Admin API key, which starts with `sk-ant-admin01-`. A prefix alone does not settle access: the required scope on either type is `read:compliance_activities`. The wizard should allow both prefixes, then send the key in `x-api-key` alongside `anthropic-version: 2026-10-21`:

```bash
curl --fail-with-body -sS \
  "https://api.anthropic.com/v1/compliance/activities?limit=1" \
  -H "x-api-key: $ANTHROPIC_COMPLIANCE_ACCESS_KEY" \
  -H "anthropic-version: 2026-10-21"
```